**How to prepare and write a first Claude skill**

A Claude skill is a folder whose `SKILL.md` file holds instructions. These steps draw on Anthropic's Complete Guide to Building Skills for Claude and cover the work up to a finished draft.

**1. Read in the recommended order.** Anthropic advises first-time builders to start with the Best Practices Guide and to reference the API docs afterward, as needed.

**2. Define the job.** The guide's quick checklist asks for 2-3 concrete use cases before any writing begins. Identify the tools the skill needs as well, whether built-in tools or MCP tools.

**3. Study working skills.** Reviewing the guide itself and example skills is a checklist item. For full, production-ready examples, look at Document Skills, which handle creating PDF, DOCX, PPTX and XLSX files; Example Skills, which show various workflow patterns; and the Partner Skills Directory, whose partners include Asana, Atlassian, Canva, Figma, Sentry and Zapier. The guide invites builders to clone these repositories, modify them for a use case and treat them as templates.

**4. Plan the folder structure.** This is the last item in the "Before you start" part of the checklist.

**5. Produce a draft.** To move faster, have the skill-creator skill generate the first version, then go through the checklist to make sure nothing was missed.

**6. Check the substance of the draft.** Four development items concern content. Confirm that the instructions are clear and actionable, that the skill includes error handling, that it provides examples, and that its references are clearly linked.